**Q: Say I need product revenue for one quarter, for a reorder cycle. Where should a skill in Anthropic's Small Business plugin get it, given the QuickBooks product summary ignores dates?**

From data that honours dates. The plugin's QuickBooks report traps file names the invoice list, or Shopify's sales dataset for the online slice, and tells skills to say which one was used. This applies whenever product revenue is needed for a window, such as a quarterly review, a reorder cycle or a price check.

For `qbo_accounting_get_sales_by_product_summary`, which always returns year-to-date, skills must never present the report as covering a period and never report period-over-period product growth from it. They read `period` off the payload and label the figures with what actually came back.